Nkechi tests software for a travel-booking company whose assistant shows Claude's replies progressively through Amazon Bedrock. She is reading a log of what the server received during one reply and wants to know what a normal sequence looks like, so that she can tell where the text starts and where the reply ends.

The assistant uses Bedrock's `converse_stream` function, whose events always arrive in a predictable order for a text response:

1. `messageStart`
2. multiple `contentBlockDelta` events containing the text
3. `contentBlockStop`
4. `messageStop`
5. `metadata`

The words that the traveller sees all come from the `contentBlockDelta` events in the middle. One detail matters when reading the log: `messageStop` is not the last event, because `metadata` comes after it. Nkechi can reproduce the sequence in Python by looping with `for event in response["stream"]:` and calling `print(event)`.